**Decision guide: which n8n plugin tool fits the question?**

The n8n plugin for Claude, listed in the Claude marketplace, includes several search tools with similar names. Choosing among them starts with the kind of object in question. This guide covers four kinds: workflows, executions (runs of a workflow), nodes and data tables.

**Is the question about an existing workflow?** To find one, the tool is `search_workflows`. To inspect it, the plugin provides `get_workflow_details`. To run it, the matching tool is `execute_workflow`.

**Is it about a run of a workflow?** Executions have two tools of their own, `search_executions` and `get_execution`. With the three above, they complete the five tools for finding, inspecting and running workflows.

**Does it concern n8n nodes?** The plugin has three node tools. One is a search tool, `search_nodes`, and the other two are `get_node_types` and `get_suggested_nodes`.

**Does it involve a data table?** Seven tools apply, and the choice depends on the action:

- Finding a table calls for `search_data_tables`.
- Making a new table calls for `create_data_table`.
- Changing a name means `rename_data_table` for the table itself and `rename_data_table_column` for one of its columns.
- Changing the set of columns means `add_data_table_column` or `delete_data_table_column`.
- Putting rows into a table is done with `add_data_table_rows`.

Each of the four object types has exactly one search tool in the n8n plugin: `search_workflows`, `search_executions`, `search_nodes` and `search_data_tables`.